# Five mistaken beliefs about Claude Managed Agents session events

Claude Managed Agents (beta) communicates through events: you send some to a session and receive others from it. These beliefs about `system.message`, the event that gives an agent system-level context mid-session, and about event history are wrong.

**"A system message swaps out the system prompt."** It adds to it. The server appends the event's content to the session's system context as a `role: "system"` turn, and the top-level system prompt remains.

**"The context lasts for one turn."** The context is privileged, system-level text that applies to the accompanying turn and to every turn after it.

**"Every subagent's model must support the event."** Only the agent's primary model is checked, since `system.message` lands on the primary thread alone. When that model lacks support for mid-conversation system injection, the API returns a `model_does_not_support_mid_conversation_system` validation error.

**"An idle session always accepts a system message."** A session that is idle with the stop reason `requires_action` has tool events pending. Until you resolve them, the API rejects a `system.message` sent by itself or sent with a `user.message`. Sessions with async tools are the exception, because they can accept a `user.message` followed by the `system.message` in that state.

**"Events that I didn't stream are out of reach."** A stream carries only what was emitted after it opened, but the history is available separately. In the Python SDK, an unfiltered list call retrieves the session's full event history, and you read each event from `data`:

```python
events = client.beta.sessions.events.list(session.id)
for event in events.data:
    print(f"[{event.type}] {event.processed_at}")
```